A solar-panel installer has two small Go programs that turn site surveys into customer proposals. One uses Claude Platform on AWS, the other Claude Models on Google Cloud (Anthropic managed). The developer would rather keep each workspace identifier in deployment settings than in committed code.

Both clients in the Anthropic Go SDK are in beta, and both accept the workspace ID in two ways: the `WorkspaceID` field on the config value, or an environment variable. The variable suits this developer.

For Claude Platform on AWS, `anthropicaws.NewClient(ctx, cfg)` takes an `anthropicaws.ClientConfig`, and the variable is `ANTHROPIC_AWS_WORKSPACE_ID`. For the Anthropic-managed Google Cloud offering, `googlecloud.NewClient(ctx, cfg)` takes a `googlecloud.ClientConfig`, and the variable is `ANTHROPIC_GOOGLE_CLOUD_WORKSPACE_ID`. The two names differ, so each deployment sets the variable that matches its own platform.